Dana is building a server that lets an AI assistant read her bakery chain's supplier files. To save effort, she considers staying silent on some incoming asks, answering only when she thinks the content is interesting. In her sketch, the client simply sends something and moves on.

That plan conflicts with how requests work in the Model Context Protocol (MCP). Request-result messages in MCP always come in pairs: the sender sends a request and expects to get a result back. When the client sends Dana's server a Read Resource Request for a supplier file, it expects a Read Resource Result in return, so her server should answer each request with its matching result. Messages that need no reply do exist in MCP, but they belong to a different category, the one-way notification messages that inform about events.